A data analyst who contributed a fix to the BigQuery plugin in anthropics/claude-tag-plugins starts receiving abusive messages from another participant. She wants to tell someone who can act, and she worries about being exposed as the person who complained.

The repository's Code of Conduct provides an address for this. Abusive, harassing or otherwise unacceptable behavior may be reported to the community leaders responsible for enforcement at **opensource@anthropic.com**. The Code states that all complaints will be reviewed and investigated promptly and fairly. It also addresses her second worry: all community leaders are obligated to respect the privacy and security of the reporter of any incident. Her step is to email opensource@anthropic.com about the messages, and the community leaders who enforce the Code then review and investigate the complaint.